**The request, Anthropic, or your policy: where the fix lies**

Turning off Anthropic Human Review during an Admin API bucket attach can be blocked at three different places in Enterprise Frontier Safeguards (EFS, in beta). When the fix is in your request, add `human_review` with type `disabled` next to the Google Cloud Storage bucket setting; that case is `human_review_on_with_external_storage`. When you need Anthropic's approval to turn review off, the code is `approval_required`. When your organization's policy rejects the request and must be changed first, you see `workspace_policy_violation`, and a policy requiring Anthropic Human Review is one possible cause.